# How to run the Claude Agent SDK Simple Chat App locally

The Simple Chat App, found in the `simple-chatapp` folder of the anthropics/claude-agent-sdk-demos repository, is a demo chat application built on the Claude Agent SDK. It pairs a React frontend with an Express backend. The project is an example meant for demonstration, and it is not ready for production as it stands.

**1. Check the prerequisites.** You need Node.js 18 or later and credentials for the Claude Agent SDK. The credentials are supplied by setting the `ANTHROPIC_API_KEY` environment variable.

**2. Install the dependencies.**

```bash
npm install
```

**3. Start the app.**

```bash
npm run dev
```

That single command brings up both halves of the application, so there is no second start command to run:

| Part | Built with | Address |
|---|---|---|
| Backend | Express + WebSocket | http://localhost:3001 |
| Frontend | Vite + React | http://localhost:5173 |

**4. Open the app.** Point your browser at http://localhost:5173. Port 5173 serves the Vite + React interface, which is where you chat. Port 3001 belongs to the Express and WebSocket backend.

In short, the Simple Chat App goes from download to a running demo with Node.js 18+, one environment variable, `npm install`, `npm run dev` and a browser tab on port 5173.